**`allowManaged*Only` locks need allowlists beside them**

The `allowManaged*Only` locks in Claude Code managed settings depend on the organization's allowlists. `allowManagedDomainsOnly` with an empty managed domain list cuts off all sandboxed outbound traffic. `allowManagedMcpServersOnly` blocks servers only if an `allowedMcpServers` list exists in a managed source or in parent settings, which a launching app supplies.

```json
{
  "allowManagedMcpServersOnly": true,
  "allowedMcpServers": [{ "serverUrl": "https://mcp.internal.example.com/*" }],
  "sandbox": {
    "network": {
      "allowManagedDomainsOnly": true,
      "allowedDomains": ["github.com", "*.npmjs.org"]
    }
  }
}
```